**A nightly digest over twenty saved articles**

A script collects twenty articles during the day and asks Claude each night for a summary with attributions. Retrieval is finished before the call, and all the articles are handled together, so having Claude call a tool would add nothing. A developer verifying citations with three hand-written passages is in a similar position, since the content is known up front. For already-fetched results, many results at once, and citation tests, the Claude Messages API offers top-level search results (Method 2): `search_result` blocks written straight into the user message. This route is unavailable in Managed Agents.